**I'm new to administering claude.ai and would rather not call another API. Can I pull project IDs for tagging out of the web interface?**

Yes. Open **Organization settings** in claude.ai, go to the spend by project or tag page (https://claude.ai/admin-settings/usage/projects), group by project, and use **Export CSV**. The **Project ID** column holds the IDs that the beta project tag endpoints accept.

Your role must be allowed to view spend by project. The file covers both kinds of project, classic ones and those in the new projects experience, but only if they had spend in the period that you choose. That period reaches back at most 30 days, so a project with no spend in that window is missing from the export.